**Hi! I'm writing my very first runner to measure my Claude app as it stands today, no experiments yet. I saw mentions of `change.md`, `change.patch` and snapshots and got nervous. Must my script generate those now?**

Not yet. An eval from `/claude-api build-eval` with only a `baseline` variant needs two things from the runner for the report builder: `results.jsonl`, with per-case scores, perf metrics and tags, and the `traces/` directory, with a transcript per case.

The files you saw describe an edit relative to the baseline: `change.md` gives the rationale, `change.patch` the diff, and the before/after snapshots the cumulative comparison. They matter the moment a `v1/` directory is added, whether you create it by hand or `/claude-api hillclimb` does.